# Filter or group? Narrowing List User Activity results

The Claude API's List User Activity endpoint (`GET /v1/organizations/analytics/users`, beta organization analytics, Claude Enterprise plan, `read:analytics` key) normally returns one row per member. Two parameters reshape that: `filter[]` chooses what is included, and `group_by[]` aggregates rows. RBAC groups are the organization's role-based access groups.

| Question | Parameter |
|---|---|
| What did certain people do? | `filter[]=user_id:user_...` |
| What did each member of one group do? | `filter[]=rbac_group_id:rbac_group_...` |
| How do groups compare in aggregate? | `group_by[]=rbac_group_id` |
| Who chatted in one claude.ai project? | `filter[]=project_id:claude_proj_...` |

**Filter rules.** Each entry has the form `dimension:value`, and the dimensions are `project_id`, `rbac_group_id` and `user_id`. Entries in the same dimension are combined with OR, and entries in different dimensions with AND. Up to 100 entries are allowed, and any other dimension returns 400. A group can be given by its tagged id or as a bare group UUID. It matches anyone who held the group at any point during each covered UTC day, which is called time-of-usage attribution.

**Grouping rules.** `rbac_group_id` is the only grouping, and others return 400. A user counts toward every group they held during each covered day, so group rows overlap and can add up to more than the organization's totals. Grouped rows suit comparisons between groups, not a breakdown that must sum to the whole.

**The project exception.** A `project_id` filter restricts each member's row to claude.ai chat activity in that project. It cannot be combined with `group_by[]` or with an `rbac_group_id` filter. Sessions are not measured per project, so every count under `chat_cowork_unified_metrics.sessions` is 0 on those rows.